Litera is a listing in the Claude marketplace, found at claude.com/marketplace/plugins/litera. It describes two kinds of work that can be done inside Claude. The first is comparing documents with what the listing calls a legal-grade redline, meaning a marked-up view of the changes between versions. The second is searching a firm's own clients, matters, relationships, finances, and experience. The listing says it is for current Litera customers.